Before a Claude Code hook is deployed, a plugin author can validate its configuration, test its script and lint its code. Three utility scripts cover these jobs, one each: `validate-hook-schema.sh` handles validation of `hooks.json`, `test-hook.sh` runs a hook against sample input, and `hook-linter.sh` looks for common issues in hook scripts. All three come with the hook-development skill of the plugin-dev toolkit, found in the GitHub repository anthropics/claude-plugins-official.